**Go developer: After adding the `googlecloud` package for Claude Models on Google Cloud (Anthropic managed), my build broke. Some imports have `/v2` and some don't. Related?**

Very likely, because mixing the two module paths doesn't compile. Pick one and use it for every import. The `/v2` route looks like this:

```bash
go get github.com/anthropics/anthropic-sdk-go/v2
```

```go
import "github.com/anthropics/anthropic-sdk-go/v2/googlecloud"

client, err := googlecloud.NewClient(ctx, googlecloud.ClientConfig{})
```

`NewClient` returns a `*googlecloud.Client` and an error. A project that stays on the bare module path runs `go get github.com/anthropics/anthropic-sdk-go`, needs v1.83.0 or later, and imports `github.com/anthropics/anthropic-sdk-go/googlecloud` with no `/v2`. The Go client for this platform is in beta.